With a limited budget for a rewrite, a startup's CTO wonders which jobs deserve the biggest model. The model guidance in `CLAUDE.md` of Anthropic's Claude Code Migration Kit says: "Token spend concentrates in loops; blast radius decides the tier, not task prestige." Blast radius here means how far an error spreads.

- Rulebook authorship and amendments get the largest available model. It is one-time work, and every error replicates into every translated file.
- Skeptic reviewers get the largest or mid tier, depending on gap complexity.
- High-volume translation implementers get the mid or small tier, because two reviewers and a compiler stand behind them.
- Fixers get the mid tier, since the compiler is the real referee.

The final model plan is the human's decision, so the CTO sets it at the feasibility gate, in prompt 00's Model plan section.